For a long time, a wine shop's catalog script has relied on a trick: it writes the first characters of Claude's reply itself so the answer starts in the right format. One copy runs on Claude Opus 4.1 and another on Claude Opus 4.5, both through the Messages API.

That trick is called prefill, meaning `messages` ends with a prefilled assistant turn. Claude Opus 5.6 rejects it, so the last assistant turn has to go before the switch. From either older model, Claude Opus 5.6 also rejects thinking budgets and the sampling parameters `temperature`, `top_p`, and `top_k`. Thinking is always on, so the script omits `thinking` or sets its type to `"adaptive"`.

On cost, Claude Opus 5.6 is cheaper per token than Claude Opus 4.5 and Claude Opus 4.1, but the same text can take more tokens. Each starting model's migration checklist covers further changes.